The sensemaking conflict frame, "I thought ____ but I observed ____", is the primary scaffold for the default below-level profile in the science reference of Anthropic's `k12-lesson-differentiation` skill. That profile applies when no formative assessment data is available. Default scaffolding runs in a set order: structured observation prompts, then misconception-surfacing sentence support, then a CER (claim, evidence, reasoning) frame. The explanation content itself is not to be pre-scaffolded.